Joining a Zoom meeting as host through the Meeting SDK has a condition: the joiner must own the meeting or have the host key. The choice between host and attendee is written into the JWT signature, the token that authenticates the app to the SDK. Per the Zoom plugin's bot authentication reference, the number 1 selects host and 0 selects participant, and that number goes in the payload's `role` field.